"Can we run this where the rest of our stack lives?" asks the lead engineer of a warehouse-robotics firm. Her team wants an agent that revises maintenance schedules until they meet a written checklist. Some of their services run on AWS and others on Google Cloud.

The feature she needs is outcomes in Claude Managed Agents, where a session is given a target and a rubric (a markdown list of criteria) and iterates toward it. Managed Agents is a beta, under the beta header `managed-agents-2026-04-01`. Outcomes are offered on three platforms, in beta on each one:

- Claude API
- Claude Platform on AWS
- Claude Models on Google Cloud (Anthropic managed)

Her AWS services can use Claude Platform on AWS, and the Google Cloud ones can use the Anthropic-managed offering there.